**I'm building an admin tool in C# with a "load more" button for Claude message batches. How do I fetch the following page only on demand?**

Use manual pagination in the Anthropic C# SDK, which leaves each page request to you. Three members of the page object do the work: the `Items` property holds the current page's items, `HasNext()` reports whether another page exists, and `Next()` fetches it.

Load and show the first page from your `AnthropicClient`:

```csharp
var page = await client.Messages.Batches.List();
foreach (var item in page.Items)
{
    Console.WriteLine(item);
}
```

Then, when the button is clicked:

```csharp
if (page.HasNext())
{
    page = await page.Next();
}
```

After that, `page.Items` contains the new page's items. The `Paginate` method suits a different job, since it fetches more pages automatically while you iterate over all results.